**`admin.admin_groups` (Claude apps gateway)**

`admin_groups` is an optional list of identity provider (IdP) group names in the `admin` block of a Claude apps gateway's `gateway.yaml`. When the `groups` claim of a gateway JWT includes one of these names, its holder has full admin access, read and write, with no API key, and is audited as `oidc:<sub>`. The setting is meant for human admins, while API keys are meant for machines. An empty entry in the list stops the gateway at boot.

```yaml
admin:
  admin_groups: [platform-finops]
```